**Keeping one Ruby Claude API client out of SDK tracing**

A Ruby application can hold two Anthropic SDK clients, one with OpenTelemetry tracing configured and one with it disabled. The choice is made at construction: the traced client receives a settings hash, and the untraced one is created by giving `Anthropic::Client.new` the argument `open_telemetry: false`.

```ruby
client = Anthropic::Client.new(open_telemetry: {tracer_provider: OpenTelemetry.tracer_provider, traces: {content_mode: :content}})
quiet_client = Anthropic::Client.new(open_telemetry: false)
```